**Where in `/usage` do Claude Code's auto mode safety checks show up?**

Open the `/usage` dialog in your terminal and look under the `Usage by model` label for the classifier's model, which is Claude Sonnet 5 by default. Claude Code's own auto mode classifier requests, the checks it makes on actions before they run, are counted in that row. The row isn't exclusive to the classifier: it also includes any other usage of the same model, so other Claude Sonnet 5 work is mixed into the figure. This applies on v2.1.326 and later with credentials such as an API key, cloud account, or Enterprise `/login` sign-in.